Lucia, a geologist, has modeling software installed on her Apple silicon MacBook. When Claude runs analysis code on the laptop, that software is out of reach, so she runs those steps herself and pastes the output into the chat.

By default, Claude Science runs code on a Mac in a virtual machine, separate from other software. The **Run directly on this Mac** setting, available on Apple silicon Macs in the Claude desktop app, runs code in a sandbox on the Mac instead. There, code can use her installed software.

Her files are less protected than in the virtual machine, and code can read folders she adds but can't change them. The setting needs app version 19.9903 or later. On Team and Enterprise plans it needs 19.28495 or later, and an Owner must allow it.